In a code migration tool, four agents each convert a different module. An engineer notices that one is rewriting the wrong directory and clicks Stop, and all the agents halt, including the coordinator.

The Stop button sent an interrupt without naming a target. In Claude Managed Agents (beta), a `user.interrupt` event that omits `session_thread_id` interrupts every non-archived thread in the session, including the primary thread. Each agent works in its own session thread, so stopping just one means passing that thread's ID. In Python:

```python
client.beta.sessions.events.send(
    session.id,
    events=[{"type": "user.interrupt", "session_thread_id": thread.id}],
)
```

The tool can offer two controls: a per-agent Stop that includes `session_thread_id`, and a session-wide one that leaves it out. In a session with dynamic workflows, an interrupt ends no workflow run, and naming a run's thread stops nothing.